Late on a Friday, a release engineer submits a pull request review from the terminal and sees nothing printed back. He assumes that it failed and is about to run it again.

The `review-pr` slash command in the anthropics/claude-cookbooks repository warns about this case. According to that command, `gh pr review` produces no output on success. The note, marked as important, says: "Only run this command once - do not retry if there is no output, as that indicates success."

The instruction is addressed to Claude and applies to the posting step, which uses this call:

```
gh pr review $ARGUMENTS --body "YOUR_REVIEW_BODY" --approve|--request-changes|--comment
```

`$ARGUMENTS` is the PR number or URL, and one of the three flags is chosen. By the command's account, the empty response that the engineer saw is the sign that the call worked.